Some text files exceed the size limits that Claude Code's Read tool usually applies, yet Claude may need all of their contents. If the context has enough room, one call can now take in the entire file. Claude Code 2.1.296 (October 9, 2026) made this possible by giving the Read tool an option named `allow_large`.